**Tools named for fields and reports in a recruiting plugin**

For reports, a recruiting plugin in the Claude marketplace lists the pair `create_report` and `search_reports`. For fields, it lists a set of three: `list_fields`, `list_field_values` and `create_ai_field`. Together these five names account for part of the 16-tool list published for the Metaview plugin for Claude.